MCP (Model Context Protocol) server support in Claude Managed Agents (beta) covers two kinds of server. Remote MCP servers qualify when they expose an HTTP endpoint, and private MCP servers are reached through MCP tunnels. As for transport, a server should support MCP's streamable HTTP transport. The SSE transport is deprecated, yet servers limited to it keep working, because an automatic fallback handles them.